Priya maintains a small Claude Code plugin for her team and wants to see real, working code for checking a file write before she writes her own. She would also like a model for checking shell commands and one for loading project information when a session opens.

The hook-development skill in Anthropic's plugin-dev toolkit, in the claude-plugins-official repository, has an example for each need. Hooks are event-driven automation scripts that run in response to Claude Code events. The skill's `examples/` directory holds three working scripts:

- `validate-write.sh` shows file write validation.
- `validate-bash.sh` shows Bash command validation.
- `load-context.sh` shows context loading on SessionStart, the event that fires when a session begins.

Priya opens `validate-write.sh` first, since it matches her immediate problem, and keeps the other two for later.